`inferenceBedrockProfile` names the AWS profile that Claude Desktop on 3P uses for inference credentials, and the name carries over to remote work. When a Code session runs over SSH to a Linux or macOS host, it signs in with the profile of that name on the host itself. Each user therefore needs the profile on each host. Give it inference access only, since the `aws` commands that Claude runs on the host use the same profile. If `claudeCodeProcessWrapperEnabled` is on, a host's launcher leads instead.